**Q: Semrush's Backlink Audit flagged a pile of links to my site and I honestly can't tell which ones matter. Can the Semrush plugin for Claude help me sort through them?**

The Semrush Skills - Automations.app plugin in the Claude marketplace includes a skill for this called `semrush-backlink-audit`. According to the listing, it reviews Semrush Backlink Audit findings and distinguishes suspicious signals from evidence that requires expert escalation. In other words, it separates findings that look suspicious from findings that need to be handed to an expert. It is a different skill from `semrush-backlink-gap` in the same plugin, which plans Backlink Gap analysis and qualifies relevant referring domains manually.